**Q: If a subagent asks for a model that's restricted, does Claude Code tell me that something else ran?**

Yes, as of Claude Code 2.1.223. When the requested subagent model is restricted, the parent model runs instead, and that release added a warning for the substitution. The warning covers requests from four places: workflow agents, forked skills, slash commands and resumed background agents. For example, if a slash command requests a subagent model that is restricted, the parent model does the work and Claude Code shows the warning.